**Copies of `MessageParam` in the Claude API Go SDK v2**

`MessageParam` in v2 (API version `2026-10-21`) is a union whose fields, such as `OfUser`, hold pointers to a role's type. A copy of a `MessageParam` points to the same message as the original. If `duplicate` is such a copy, setting `duplicate.OfUser.Content` changes the original too. In v1, where `MessageParam` was one struct with `Role` and `Content` fields, setting `duplicate.Content` changed only the copy.